**Decision guide: a 404 on some Safety Cases API message reads**

Use this guide when most requests to read a flagged message (message reads) succeed through the Safety Cases API and a few return 404.

**Have you ruled out a temporary error?** Check the request against the limits on message reads, then try it again later. This 404 can clear up.

**Could a cause common to all platforms apply?** The message may have expired or may no longer be flagged. It's also possible that none of your Safety Cases lists it.

**Are you on Claude Platform?** Consider user profiles. If you sent the message with a user profile, your credential may be one that can't read such messages. The `anthropic-user-profile-id` header may also fail to match the message.

**Are you on Claude Platform on AWS or Claude Models on Google Cloud (Anthropic managed)?** Four more causes are possible:

- You sent the message with a user profile.
- The message predates the workspace's use of its safety data bucket.
- The message predates the availability of message reads on your platform.
- No stored copy of the message exists. On these platforms, such a read can return either a 404 or no content.

**Did the read return no content?** In that case `details.content` is `null`, and `details.model` may be too. Look at `details.content_unavailable_reason.type`: `not_captured` means a copy was never stored, and `stored_copy_unavailable` means Anthropic can't return the copy that was stored. Turn to your own logs of message IDs.

**Is the 404 lasting?** Investigate the message another way. The Safety Case still needs your response within its 7 days.